**Q: Sonnet 4.5 and 4.6 are only a point release apart, so they share the same status, I'd guess? I call the Claude API directly.**

They differ. Claude Sonnet 4.6 is a previous-generation Sonnet that resolves straight to its ID, `claude-sonnet-4-6`. Claude Sonnet 4.5 (`claude-sonnet-4-5-20250929`) is retired on Anthropic-operated platforms, with a retirement date of November 30, 2026, so it isn't available to you on the Claude API. One exception exists elsewhere: Amazon Bedrock's `bedrock-runtime` still serves Sonnet 4.5.

For code that used 4.5, the suggested replacement is Claude Sonnet 5.6, `claude-sonnet-5-6`, rather than the neighboring 4.6. Choose `claude-sonnet-4-6` when a requirement names Sonnet 4.6 specifically.